**Connecting Link to Claude Duet**

Link, Stripe's digital wallet, is built into Claude Duet, so it doesn't appear in the connectors directory. It is connected from Claude Duet itself:

1. Select your avatar in Claude Duet.
2. Select the option to connect payments, then choose Link.
3. Sign in to your Link account and approve access.

Claude Duet is a research preview for Pro and Max plans in the US, and a US payment method is required.